**All our Claude Code traffic goes through an LLM gateway via `ANTHROPIC_BASE_URL`, and prompts work fine. Shouldn't fast mode work through the gateway too?**

One request bypasses it. Before Claude Code offers fast mode (faster responses at a higher per-token price) on the Anthropic API, it checks whether your organization has fast mode available. That availability check goes directly to `api.anthropic.com` and does not follow `ANTHROPIC_BASE_URL`.

If your network sends Claude traffic through the gateway and blocks direct egress to `api.anthropic.com`, inference requests succeed while the check fails. The check does use a configured HTTP proxy, so it can still get out that way. When `/fast` reports network connectivity issues, allowlist direct egress to `api.anthropic.com` or set `CLAUDE_CODE_SKIP_FAST_MODE_NETWORK_ERRORS=1`.